Two organizations calling the Claude API may be allowed different amounts of traffic, and one organization may see different allowances for different Claude models. The reason is that these allowances are set by tier and by model. They are the API's rate limits, and anyone sizing a workload should read the figures currently in force from `https://platform.claude.com/docs/en/api/rate-limits.md`.